Four carveouts are required in a non-disclosure agreement by default when an organization has supplied no NDA playbook of its own: independently developed, publicly available, rightfully received from a third party, and required by law. A carveout here is an exclusion from the agreement's confidentiality obligations. This list of four appears among the market-standard fallback defaults in triage-nda, the NDA pre-screening skill that Anthropic includes in the Legal plugin of its GitHub repository anthropics/knowledge-work-plugins.